**A tour of a Claude app eval's output directory**

Consider a team that has just evaluated a recipe-suggestion flow built on the Claude API. It had no results layout of its own, so the runner used the default location, `.claude/hillclimb/<flow>/baseline/`, with the flow's name in place of `<flow>`. For now `baseline/` stands alone. If the team later runs the hillclimb loop, `v1/`, `v2/` and so on will appear next to it under the same parent.

The first stop is `results.jsonl`, which holds rows keyed by `(case, rep)`, meaning a case and a repetition of it. Each case carries its full transcript, `usage`, cost and grade, all taken from one model call. That requirement would apply equally if the team had kept a layout of its own.

One case here ended in a refusal. A refusal is a graded outcome, so its failure class, the label for why the attempt failed, sits in `grade` or in the row's `meta`.

The second stop is `errors.jsonl`, the sidecar for harness failures. One `(case, rep)` shows up on two lines because its grader crashed twice, and the file is append-only across resumes, with one line per failed attempt. Neither crash was written to `results.jsonl`. Had one taken the slot, resume would have skipped the case for good. A third attempt succeeded, and its row in `results.jsonl` supersedes both error lines.

Those two lines still matter for money. The model calls completed before the grader crashed, so each error row holds the attempt's `model` and `usage`. The spend total for the run adds that usage to the usage of the scored attempt, since billed-but-failed calls are still spend.